Claude Managed Agents, a beta feature on the Claude API and Claude Platform on AWS, has the status "Not eligible" for zero data retention (ZDR). One exception applies: self-hosted Managed Agents under Legacy ZDR. Both parts of that exception matter, because it names self-hosted Managed Agents and it names Legacy ZDR specifically. Managed Agents sessions are stateful resources whose transcripts persist until you delete them.